**I have two IDs in my notes and forgot which is which. How do I tell the user ID from the Workspace ID for a Claude API member lookup?**

Look at how each one begins. In the example response of the Claude API's Get Workspace Member endpoint, the user ID starts with `user_`, as in `user_01WxYzAbCdEfGhJkMnPqRsTu`, and the Workspace ID starts with `wrkspc_`, as in `wrkspc_01AbCdEfGhJkLmNpQrStUvWx`. Note that the Workspace prefix is abbreviated rather than spelled out as a full word. In the request path `/v1/organizations/workspaces/{workspace_id}/members/{user_id}`, the Workspace ID follows `workspaces/` and the user ID follows `members/`.